`:rawPredict` and `:streamRawPredict` are the two URL endings for Claude Models on Google Cloud (Google managed), and the second is a separate endpoint used for streaming. Requests to this offering identify the model in the URL rather than the body, with a path that contains:

```text
.../publishers/anthropic/models/{model}
```

The version goes in the request body under `anthropic_version`. This differs from the Claude API format, which uses an `anthropic-version` header.